An active private offer, the absence of a Zero Data Retention (ZDR) arrangement, and a Claude Console sign-in with the Admin role together let an organization on Claude Platform on AWS enable HIPAA readiness. A company that already has ZDR uses another AWS account to create a separate organization and obtains an active private offer for that one too. After an offer is accepted, a wait of a day or longer for the **HIPAA compliance** card is possible. If it still doesn't show, or the requirements aren't met, the Anthropic account representative or sales team is the contact.